**Why is `requests` null in my Claude cost breakdown?**

*Grouped the cost report by `cost_type`. Every `requests` value is null. Bug?*

No, that is the defined behavior. In the Claude API's beta `GET /v1/organizations/analytics/cost` endpoint, `cost.requests` is the number of API requests in a row's scope. It becomes null whenever `group_by` includes `cost_type` or `token_type`, because a request count can't be attributed to individual cost components. To get the count, read it from the ungrouped response.

The field also counts something different for sandbox and code-execution events. There it counts execution spans rather than HTTP requests, and those rows appear with `product: null`, so don't treat that number as a count of HTTP calls.